**`user_profile_id` in Create External Key**

`user_profile_id` is an optional body parameter of the Claude API's beta Create External Key endpoint (`POST /v1/organizations/external_keys`). It binds the new key to a user profile, which represents one of your customers, so a customer's key should be bound to that customer's profile. Two limits follow from binding. The key can only be attached to a Workspace that has the same user profile, and the binding cannot be changed afterward.